The dependency-map prompt in the Claude Code Migration Kit, `prompts/01-dependency-map.md`, is a template with three placeholders to fill in. `[your dependency mechanism]` names what the map script parses, such as imports, include directives or build files. `[crate / package / module]` names the target language's unit of partition. `[reviewer model]` names the model that the map's reviewers run on, and its value comes from the Model plan signed off at the feasibility gate.